Once a search engine optimization audit has been delivered, the user is asked "Would you like me to:" and given five options. They can get content briefs for the top keyword opportunities, optimized title tags and meta descriptions, a content calendar built from the gap analysis, a deeper look at any part of the audit, or a repeat run for another competitor or domain. This closing question is the Follow-Up step of the `/seo-audit` skill in Anthropic's marketing plugin.